Open Safety Cases need attention before a workspace's customer-owned bucket is changed or removed in Enterprise Frontier Safeguards (EFS, in beta). Respond to each open case, then wait until it closes. Responses are files that your team creates in the bucket, such as `<organization ID>/review-responses/<case_id>.json`. If the workspace's bucket is changed or removed first, Anthropic might not read the response file.